"AI-ASSISTED DRAFT - REVIEW REQUIRED" is the heading of the disclaimer that the Decision & Notification subskill of Anthropic's Prior Authorization Review Skill requires on every notification letter. It must appear prominently at the top of the document, before any other content. LCDs and NCDs are the Medicare coverage policies that the review reflects. The full text reads:

```
⚠️ AI-ASSISTED DRAFT - REVIEW REQUIRED
Coverage policies reflect Medicare LCDs/NCDs only. If this review is for a
commercial or Medicare Advantage plan, payer-specific policies were not applied.
All decisions require human clinical review before finalization.
```